# Reference: four Claude Code settings from versions 2.1.129 to 2.1.136

### `worktree.baseRef`
- **Added:** 2.1.133 (May 7, 2026)
- **Values:** `fresh` (default) or `head`
- **Effect:** picks the starting point for new git worktrees. `fresh` branches from `origin/<default>`, and `head` branches from local `HEAD`.
- **Scope:** `--worktree`, the `EnterWorktree` tool, and agent-isolation worktrees.
- **Warning:** `EnterWorktree` had used local `HEAD` since 2.1.128, and the default put it back on `origin/<default>`. Unpushed commits carry into new worktrees with `worktree.baseRef: "head"`.

### `skillOverrides`
- **Made to work in:** 2.1.129 (May 6, 2026)
- **Effect:** controls how visible a skill is.

| Value | Result |
|---|---|
| `off` | Hidden from the model and from the `/` menu |
| `user-invocable-only` | Hidden from the model only |
| `name-only` | Description collapsed |

### `sandbox.bwrapPath` and `sandbox.socatPath`
- **Added:** 2.1.133 (May 7, 2026)
- **Kind:** managed settings
- **Platforms:** Linux and WSL
- **Effect:** they specify custom locations for the bubblewrap and socat binaries, respectively.

### `settings.autoMode.hard_deny`
- **Added:** 2.1.136 (May 8, 2026)
- **Effect:** holds rules for the auto mode classifier, the component that evaluates Claude's actions in auto mode. These rules block unconditionally.
- **Warning:** neither user intent nor an allow exception lifts a `hard_deny` block, so a rule that needs exceptions does not belong here.

`skillOverrides` differs from the others in its history. The release that lists it reported that the setting now worked, whereas the worktree, sandbox and auto mode keys were reported as additions.